**Q: Staging and production agents should run different versions of our repo's skills. What controls that?**

The `checkout` setting on the `github_repository` resource does (it's `Checkout` in C# and Go). In Claude Managed Agents (beta), the skills a session discovers in `.claude/skills` follow whatever state of the repository is checked out. Point `checkout` at a branch or a commit, and the session finds the skills as they exist there. Omit it, and the session uses the repository's default branch.

For your setup, staging sessions could set `checkout` to a development branch while production sessions name a specific commit. The scan happens once, at session start, so later commits to the branch require a new session.